**The format behind Claude's tool argument definitions**

Tool calling requires a convenient way to describe a function's parameters and to validate data. A general-purpose specification for data validation already did both jobs and was in wide use, so the AI community took it up. That specification is JSON Schema. A developer who defines arguments for a Claude tool is writing in this established format, which was not created for AI or for tool calling.